**Decision guide: provisioning for Claude when Ping Identity handles SSO**

Claude Team plans, Enterprise plans, and Console organizations can all use Ping Identity for single sign-on (SSO), through PingOne or through PingFederate. Provisioning options are narrower than sign-in support, so two questions settle what to configure.

**Which kind of Claude organization is it?**

- *Team plan:* SCIM provisioning is not available. Skip the SCIM step of the setup. JIT (just-in-time) provisioning can be used in its place.
- *Enterprise plan:* SCIM provisioning is available.
- *Console organization:* SCIM provisioning is available only if the organization is an eligible one.

**If SCIM is available, which Ping product is in use?**

- *PingOne:* Open the settings of the Claude application and go to the Provisioning tab. Enable Outbound Provisioning there, then fill in two values, the SCIM endpoint URL and the access token.
- *PingFederate:* Configure an outbound provisioning channel and set the SCIM endpoint as its target. This is a general approach, since PingFederate configurations vary significantly by version and deployment.

For both products, the SCIM values are copied from the WorkOS setup flow, the SSO setup flow found in Claude's Identity and access settings.

As an example, a company on an Enterprise plan that runs PingFederate and wants SCIM builds the outbound provisioning channel. A company on a Team plan that runs PingOne leaves out the Provisioning tab step and can use JIT provisioning.